**Q: Claude in Chrome did something strange that I didn't ask for. Where do I report it? Is that the same place I'd go for an account problem?**

They're different routes. Claude in Chrome has three ways to report issues:

- **Unexpected behavior:** report suspected prompt injection, meaning you suspect that instructions from someone other than you influenced what Claude did. This fits your case.
- **Feedback on a response:** give a thumbs up or thumbs down on Claude's responses in the side panel.
- **Technical issues or account problems:** contact Support.

Anthropic uses this feedback to improve Claude's browser capabilities and safety measures.